An analyst at a logistics company opens Claude's panel in Chrome at work and notices that it looks older than the one a friend uses on a personal Max subscription. The company is on an Enterprise plan.

The difference comes from how Claude in Chrome treats plans. On Pro, Max, Ultra, and Team plans, the side panel runs as a Claude Cowork session. On Enterprise plans, an owner or admin has to enable two things for the organization first: Claude in Chrome and Cowork in the cloud. Until both are enabled, the side panel uses the classic experience, which is what the analyst is seeing.

The fix is in the admin's hands. The analyst should contact the admin and ask for both Cowork in the cloud and Claude in Chrome to be turned on for the organization.